**Setting a redact or strip variable**

`SELF_HOSTED_AGENT_PROXY_REDACT_HEADERS`, `SELF_HOSTED_AGENT_PROXY_REDACT_QUERY_KEYS` and `SELF_HOSTED_AGENT_PROXY_STRIP_HEADERS` are environment variables of Claude Code's self-hosted Agent Proxy. They control which values stay out of the checks the proxy sends to Anthropic. Apply one in this order:

1. Before redacting a value, check how that affects the rules in your Claude Tag bundles.
2. Set the variable in the proxy's systemd service file on a VM, or in the pod spec in Kubernetes.
3. Restart the proxy.